An internal gateway at a news publisher lets teams pick any Claude model. Its maintainer wants a startup check: turn on reuse of repeated prompt openings only when the configured model can do it.

The feature is prompt caching, enabled in the Messages API with `cache_control`. These model IDs are listed as supporting it:

* Fable: `claude-fable-5-2`, `claude-fable-5-1`, `claude-fable-5`
* Mythos: `claude-mythos-5-2`, `claude-mythos-5-1`, `claude-mythos-5`, `claude-mythos-preview`
* Opus: `claude-opus-5-6`, `claude-opus-5-5`, `claude-opus-5`, `claude-opus-4-8`, `claude-opus-4-7`, `claude-opus-4-6`, `claude-opus-4-5-20251101`
* Sonnet: `claude-sonnet-5-6`, `claude-sonnet-5-5`, `claude-sonnet-5`, `claude-sonnet-4-6`
* Haiku: `claude-haiku-5-5`, `claude-haiku-4-5-20251001`

Two of the twenty IDs, those for Claude Opus 4.5 and Claude Haiku 4.5, end in a date suffix, so the check should compare those strings in full. Claude Mythos 5.2, 5.1 and 5 have limited availability.